Per-key exceptions are the Claude Code managed settings keys that don't simply come from the one selected managed source. By default, Claude Code picks a single source by rank, with server-managed settings (fetched from Anthropic) above endpoint-managed settings (MDM or a managed settings file), and reads most keys from it. The exceptions include cross-source lock keys, a small set such as the sandbox allowlist locks; the `env` block; `allowedProviders`, where a machine-set list and a server-managed list combine in v2.1.285 or later; login keys such as `forceLoginOrgUUID` and `forceLoginGatewayUrl`; and `customHeadersHelper`, `enforceAnthropicSignIn` and `allowedAdminConsoleOrgUUIDs`.